**Troubleshooting MCP App UI in Claude**

These entries cover MCP Apps, the interactive interfaces that appear inside Claude conversations.

**Symptom: a dropdown is cut off or overlaps the host interface incorrectly.**
Cause: menus and popovers, including dropdowns, context menus and popover panels, can get clipped by container boundaries or run into z-index conflicts with the host UI.
Fix: replace the hidden menu with a control that stays visible. Segmented buttons, toggles and inline options are the preferred choices.

**Symptom: the app's expand button opens full screen for some users and a side panel for others.**
Cause: the side panel, which keeps an app open beside the conversation on web and desktop, isn't available in every organization or conversation. A fullscreen request from a click or key press in the app opens the side panel where there is one. Where there isn't, the same request opens the app full screen if Claude offers that mode.
Fix: design for both outcomes. The app reads the `fullscreen` display mode in the panel just as it does in full screen, so lay out by the container's size rather than by the mode.

**Symptom: mobile users see the first carousel item and never swipe.**
Cause: nothing indicates that the inline carousel, a horizontal row of side-by-side items, continues.
Fix: let the next card peek into view, which signals that the row scrolls.

**Symptom: the main button on a mobile carousel card is awkward to tap.**
Fix: design for thumb reach by keeping primary actions in the lower portion of each card.